"List updatable firmwares" is a Zoom Phone API endpoint placed in the Firmware Update Rules group of the Zoom plugin's granular OAuth scopes reference (anthropics/knowledge-work-plugins). Its scope names the resource `list_firmwares`, which sets it apart from the rule scopes in the same group, such as `phone:read:list_firmware_update_rules:admin`. The endpoint requires one of these two forms:

```
phone:read:list_firmwares:admin
phone:read:list_firmwares:master
```